Work can begin in the background of a Claude Managed Agents session without anyone requesting it: an agent whose multiagent type is `multiagent_20261001` has dynamic workflows (beta) unless its definition turns them off, and it can start a run without being asked. On a self-hosted server, such a run executes a script that the agent wrote to start many agents. A client application that wants to see what is happening can do so by following the workflow run's states and events.